**Running a mod's side job at low effort in Claude Code**

A quick side job started by a Claude Code mod does not have to match the effort of the surrounding session. Since release 2.1.318, such a job can run at `low` whatever the session is set to, and its result states which effort was sent. The mechanism is the `effort` option that this release added to a mod's `$.model.fork`.